**I followed a colleague's notes for connecting an AWS KMS key to Claude, and they told me to check the Console sidebar first. What am I looking for?**

Look for the label **Account managed by AWS** in the Claude Console sidebar. It decides which procedure you use for customer-managed encryption keys (CMEK), the feature that lets Claude use an encryption key you own.

If the label is there, stop before you write a key policy or create a key from those notes. The standard AWS KMS setup for CMEK doesn't apply to your organization, and the path to follow is CMEK on Claude Platform on AWS. Without the label, that exception doesn't concern you, and you can continue with the regular AWS KMS steps.